**Q: My Claude API response used server-side fallback, and `usage.iterations` shows 535 input tokens for the model that refused. So I was charged for those 535 tokens?**

Not necessarily. In server-side fallback, the beta feature that retries a refused request on another model, a declined attempt lists its tokens in `usage.iterations` regardless of whether it was billed. Seeing a count there doesn't establish that you paid for it.

Start with how far the attempt got. If it declined partway through its output, it was billed. If it declined before any output, it was billed only when the refusal falls in a billed category. To learn the category, find the `fallback` block that comes after the declined attempt and read its `trigger.category` value.